**Worked example: a return question with a catch**

The Claude Cookbook recipe on generating synthetic test data (August 2024) tests a support bot template with two variables, DOCUMENTS and QUESTION. The Python notebook sets `MODEL_NAME` to `claude-sonnet-5-5`. When a further test case was generated for this template, the company remained Acme Corporation, while the knowledge base and the question were both new.

**What Claude planned.** Its planning output set a standard for test questions: they should draw on more than one policy section and include a wrinkle, such as a sale item or a return past the window, so that the test shows whether the bot reads carefully or merely matches keywords. Claude then stated its intent to ask about returning a product covered by a policy exception, with a related follow-up that the documents only partly answer.

**What it generated.** The customer bought Acme Anvil Boots about 5 weeks ago, guesses that they weigh 45 lbs, and has worn them around the house a few times. The boots are not defective. The customer asks about the return window, shipping costs, deductions from the refund, and receiving a gift card instead.

**Which policy lines apply.** The generated documents allow returns within 45 days of delivery, but only for unused items in original packaging. Customers pay return shipping unless the item was defective, damaged in transit, or sent in error. Items over 40 lbs returned for reasons other than a defect carry a $9.95 restocking fee. Store credit is issued as an Acme Gift Card. A reply that cites only the 45-day window overlooks the condition that the item be unused.